**Who maintains MCP right now? Is there a list?**

There is. The current maintainers of the Model Context Protocol (MCP) project are named in `MAINTAINERS.md`, a file in the specification repository, `modelcontextprotocol/modelcontextprotocol`, on GitHub. You can read it on the main branch at https://github.com/modelcontextprotocol/modelcontextprotocol/blob/main/MAINTAINERS.md.

The list is handy if you aren't a member of the `modelcontextprotocol` organization, because you then need a member or maintainer to open a specification pull request that credits you. For related questions, look elsewhere: each working group's page names that group's leads, the Governance document covers who decides what, and the Contributor Ladder is for people who want a bigger role.